**Q: Separate endpoint for approving tool calls? Managed Agents, PHP. I only know the one for prompts.**

You already know it. In the Claude Managed Agents PHP SDK, `$client->beta->sessions->events->send($session->id, events: [...])` delivers user messages and tool confirmations alike. What changes is the event you put in `events`, which accepts plain arrays as well as typed params objects.

```php
use Anthropic\Beta\Sessions\Events\ManagedAgentsUserToolConfirmationEventParams;

// Plain array: a prompt
$client->beta->sessions->events->send($session->id, events: [
    ['type' => 'user.message', 'content' => [['type' => 'text', 'text' => 'Check the build script']]],
]);

// Typed object: the answer to a tool call paused for approval
$client->beta->sessions->events->send($session->id, events: [
    ManagedAgentsUserToolConfirmationEventParams::with(result: 'deny', toolUseID: $event->id),
]);
```

Here `$event` is the tool-use event that paused. The `::with()` call as written needs PHP SDK 1.0.0 or later; earlier versions require a `type:` argument on most `::with()` calls.